Ravi runs twelve self-hosted Claude Code runners and plans to route only three of them through a new proxy VM. He intends to upgrade those three and leave the other nine alone until next month.

That plan can break the nine. With Claude Code's self-hosted Agent Proxy (public beta), all runners in a self-hosted environment must be updated to Claude Code v2.1.352 or later before the environment's first Agent Proxy key is issued, including runners that won't use the proxy. Once the environment has a key, new sessions on a runner that started with an outdated Claude Code can fail with `Required update to continue`. Sessions that are already running can fail too.

Ravi therefore updates all twelve runners first and issues the key afterward. He warns his developers, because replacing or stopping a runner interrupts its sessions and can lose unpushed work.